A cocktail-menu designer for bars wants its backup model tuned separately, so the developer starts adding request options to the backup's entry until the API pushes back with a 400 `invalid_request_error`:

```text
fallbacks.{index}: '{field}' is not a supported field. Supported: model, max_tokens, output_config, speed, thinking.
```

In server-side fallback, the beta that retries refused requests on another model (header `server-side-fallback-2026-07-01`, on the Claude API and on Claude Models on Google Cloud (Anthropic managed)), an entry in `fallbacks` has five possible fields: `thinking`, `speed`, `output_config`, `max_tokens` and `model`. The rejected field is one that only the request itself can set, so it comes out of the entry. An entry using supported fields looks like this:

```json
{ "model": "<a permitted fallback model>", "max_tokens": 2048 }
```